**Can any user of the Masnet plugin have Claude change the company's settings?**

No. In the Masnet plugin for Claude, which covers Chile's public procurement, company settings are handled by the `masnet-configuracion` skill, and it works only with an Administración (administration) connection. The skill's stated job is to propose changes to the company's configuration in Masnet. It is intended for the moment when the person who administers the company's Masnet asks to create, change or remove something in Configuración, Masnet's configuration area. Tags (etiquetas) are one example: an administrator could ask for a new tag, and the skill would propose that change.